**I signed up for the Claude Duet waitlist a while ago. When do I get in?**

No date is promised. Claude Duet, the research preview of Claude that works in your connected apps, opens access in waves, and joining the waitlist doesn't guarantee a specific date. People are added gradually, and an email arrives when it's your turn. While you wait, check that you qualify: the preview is for Pro, Max, and Ultra plans in the US, India, Indonesia, Brazil, and Japan, and Enterprise plans aren't included yet. Features can also change during the research preview, so the app you eventually receive may differ from what you read about when you joined.